**Q: Each Claude model in my router has its own system prompt and tools, and they never change. Since they're fixed, preserved thinking should be fine, right?**

Fixed per model is not always enough. The Claude API's prefix check verifies that the conversation before a replayed `thinking` block, including `system` and `tools`, is unchanged. When one model that runs this check reads blocks from another model that runs it, the reader sees blocks produced under a different prompt or tool set, and that is a prefix break. Claude Opus 5.5 reading Claude Sonnet 5.5 blocks is such a pair. Send identical `system` and `tools` to any two models where one checks the other's blocks. Any other model in the route may keep its own prompt and tools, provided they stay unchanged across its turns.